Logs for a Java bike-shop chat assistant show only successful calls, yet in the longest conversations it seems to lose details the customer gave earlier. The developer had set a small output limit because answers about tire sizes are brief.

That limit is the thing to check. The app uses threshold compaction, the beta Messages API feature (edit `compact_20260112`, header `compact-2026-01-12`) that summarizes older context at a token threshold. The request's `max_tokens` caps the summary as well as the reply. When it is too low, the summary can be cut off or missing, and the API returns no error, so monitoring for failures reveals nothing.

He should raise the limit, which is spelled `maxTokens` in Java and PHP, `MaxTokens` in C# and Go, and `max_tokens` in Python. On Claude Opus 5.6, it should be at least 16,000.